# Attributing a Claude Message Batch to another party

When an organization submits a Message Batch to the Claude API on behalf of someone outside that organization, it can attribute the whole batch to a user profile ID in one place. The attribution covers all requests in the batch. If one request carries a conflicting value in its `user_profile_id` body field, that individual request is errored. The batch-wide value is set with the optional `anthropic-user-profile-id` header on `POST /v1/messages/batches`.